**Q: Reviewing a pull request that adds Claude's code execution tool with no beta header. Surely it will be rejected without one?**

It won't be. None of the current versions of the Claude API's code execution tool requires an `anthropic-beta` header. There are three, and each builds on the one before it:

1. `code_execution_20250825`
2. `code_execution_20260120`
3. `code_execution_20260521`

Every model that supports the tool accepts all three, so a tool entry such as this one in the Python SDK is enough:

```python
tools=[{"type": "code_execution_20250825", "name": "code_execution"}]
```

The legacy code execution beta headers remain valid opt-ins, so existing code that still sends one doesn't have to drop it. On Claude Haiku 4.5, the two newer versions are accepted but behave like `code_execution_20250825`.